**If I skip both the CLI and the SDK and write a self-hosted Claude Managed Agents worker from scratch, what am I signing up to implement?**

Everything that the SDK workers do. You call the Environments Work endpoints directly, which gives you more control. For the Managed Agents beta, your worker's duties include these:

- Acknowledge each work item.
- Send heartbeats.
- Download the agent's skills.
- Run only the tool calls that the session's permission policy allows.
- Return each result as a `user.tool_result` or `user.custom_tool_result` event.
- Stop the item at the end.

That list is partial, so check your implementation against the worker source in the Python, TypeScript or Go SDK.